A build engineer wants an agent to compile a large codebase, a job that takes a long time and needs a lot of memory plus a particular set of installed tools. A colleague in marketing technology has a similar question about generating images. Both ask who decides how big the machine is.

With self-hosted sandboxes for Claude Managed Agents, the customer decides. The feature, which Anthropic released in public beta on May 19, 2026, moves tool execution to the customer's own configured environment. Two things are set on the customer's side: resource sizing and the runtime image. Anthropic names long builds and image generation as examples of compute-heavy work, and says agents doing such work get the CPU, memory and capacity the task needs. The build engineer sizes the sandbox for the compile and chooses the image it runs.